**LLM gateway API formats for Claude Code**

An LLM gateway is a service that receives Claude Code's requests and forwards them to an upstream model provider. To work with Claude Code, it must expose at least one of three API formats to clients: Anthropic Messages, Amazon Bedrock InvokeModel, or Google Cloud's Agent Platform rawPredict. A single format meets the requirement. Each format has its own environment variables that select it on the client, its own endpoints, and its own headers or body fields that the gateway has to forward unchanged.